# Mentoring conversation: tuning threshold compaction for a coding assistant

*A new engineer and a senior colleague discuss a Messages API assistant built on Claude Sonnet 5.6. It uses threshold compaction, the beta feature that summarizes older context automatically.*

**New engineer:** I'd like Claude Haiku 5.5 to write the summaries while Claude Sonnet 5.6 handles the conversation.

**Senior:** That split isn't offered. Summarization uses the model given in the request, so here it's Claude Sonnet 5.6.

**New engineer:** Could we compact very early instead, say at 30,000 tokens?

**Senior:** The trigger counts input tokens and has a floor of 50,000. Leave it unset and it's 150,000. Something like `"trigger": {"type": "input_tokens", "value": 60000}` in the `compact_20260112` edit would be valid.

**New engineer:** We send `tools` with every request. Does that matter?

**Senior:** It does. With tools defined, the request's model, Claude Sonnet 5.6 for us, will occasionally call one during the internal summarization step. No summary gets written, and the `compaction` block in the response has `content: null`.

**New engineer:** How do we avoid it?

**Senior:** Set the compaction `instructions` and say outright that tools are off limits. This wording is a ready example: "Summarize the transcript inside <summary></summary> tags. Include relevant information in the summary for continuing the task in the next context window. Do not call any tools while writing this summary; respond with text only."

**New engineer:** And if we move to message threads?

**Senior:** Then that remedy is gone, because a message thread doesn't accept `instructions`.